Before recommending an add-on to her department, Priya, a university research administrator, wants a short inventory of the built-in abilities it brings and the files each one relies on.

For the productivity plugin in Anthropic's knowledge-work-plugins repository, the inventory is two skills, one of the component types a plugin bundles alongside connectors, slash commands and sub-agents.

The first skill, `memory-management`, is the two-tier memory system: CLAUDE.md holds working memory, and the memory/ directory holds deep storage. It supports the workplace memory that teaches Claude a user's shorthand, people, projects and terminology.

The second skill, `task-management`, is markdown-based task tracking using a shared TASKS.md file, the list that Claude reads, writes and executes against. Priya's note to colleagues can list exactly these two skills.